`claude_published_artifact_deleted` (object `ClaudePublishedArtifactDeleted`) is a compliance activity type returned by the Claude API endpoint `GET /v1/compliance/activities`. It records that a published Claude artifact was deleted or unpublished. The action may have been taken by the artifact's creator, by an organization admin, through the Compliance API, or by Anthropic, for example when the artifact was removed for a policy violation. One artifact can have more than one of these activities, such as when its deletion is retried.